**To pull back Skip all approvals, can I just delete the key from our config?**

We enabled the mode in Claude Desktop on 3P for a trial and want it gone, including in tasks people have open right now. It's off by default, so removing the key should be the same thing, right?

**Answer:** For open tasks, don't remove it. To end the **Skip all approvals** mode in tasks that are already open, keep `skipApprovalsEnabled` in your managed configuration and set it to `false`:

```json
{ "skipApprovalsEnabled": false }
```

This matters because in that mode (Claude Desktop 20.3155.0 or later, also called bypass permissions mode) Claude uses connectors, edits files, runs shell commands, and opens web pages without asking, and no safety classifier reviews those actions.